While upgrading a Go terminal app that turns git history into release notes with Claude, a maintainer finds that one client option is marked deprecated. It was chosen originally because a credential warning cluttered the output that users pipe into files.

The option is `option.WithConfigQuiet`. In the Go SDK v1 it suppressed a warning that the SDK logged. The Go SDK v2, which uses Claude API version `2026-10-21`, no longer logs that warning, so `option.WithConfigQuiet` now does what `option.WithConfig` does and is deprecated. Replace it with `option.WithConfig`; the old warning won't return.

Check the neighboring options during the edit. `option.WithConfig` is one of five credential options, along with `option.WithAPIKey`, `option.WithAuthToken`, `option.WithProfile` and `option.WithFederationTokenProvider`. Passing two of them to `anthropic.NewClient` in v2 makes every request from that client fail, since `NewClient` itself returns no error.